Some time ago a freelance developer built a Python tool that lets a property agency draft listing text with Claude. The project still pins a version of the `anthropic` package that starts with a zero. The agency has asked her to bring the dependencies up to date, and her plan so far is to bump the number, run the tool and fix whatever looks wrong.

There is a more direct route. The `anthropic` package is the Anthropic SDK for Python, which provides access to the Claude API from Python applications, and it has a v1 migration guide written for developers upgrading from a `0.x` release. The guide is kept in the anthropics/anthropic-sdk-python repository. Since her pinned version is a `0.x` release, she should read it before changing the pin, and confirm that the tool runs on Python 3.10 or later, which the SDK requires.